`mcpFileUploadsEnabled` and `mcpFileDownloadsEnabled`, the Claude Desktop managed keys that allow file uploads to and downloads from managed MCP servers, gained an approval step in v19.56994.1 (2026-12-22). After that release, Claude asked once per server before the first file it sent, and once per server before the first file it saved. A scheduled task moved no files until a user approved.